**Bundling a view script that uses `app.registerTool`**

`app.registerTool` with zod, in the MCP Apps SDK, comes with a bundling requirement when the script imports its packages by name. A browser can't resolve these names, so the script of the view (the rendered instance of the app's UI in Claude) must be bundled. The TypeScript imports in question are:

```ts
import { App } from "@modelcontextprotocol/ext-apps";
import { z } from "zod";
```

A view that loads the SDK from a CDN should register its app tools, the tools Claude calls to change the open app, with the `onlisttools` and `oncalltool` handlers instead.